Write, respond, close: that sequence is how Anthropic and your team handle messages that need investigating. It begins with Anthropic placing a JSON file and message Transcripts in your Case bucket. Your team answers by writing a response file to the same bucket, after which Anthropic closes the matter. This request to investigate is called a Safety Case, and it belongs to Enterprise Frontier Safeguards, a beta feature of Claude Platform. Access comes through your agreement with Anthropic, for example the Commercial Terms of Service, the Service Specific Terms and the Internal use only terms.